Verizon's Data Breach Investigations Report, in the edition that was the latest when Anthropic Cybersecurity Lead Michael Moore cited it on December 18, 2026, measured how well organizations close known holes. It found that in 2025 organizations fully remediated only 26% of the CISA Known Exploited Vulnerabilities found in their environments, a drop from 38% the year before. The median time to full resolution grew from 32 days to 43. Moore used these figures in "Seven security projects for defenders to start now" to open the case for shortening vulnerability and patch timelines.